Immutability per version is the rule that governs agent objects in Claude Managed Agents, which the Go SDK exposes in beta under `client.Beta.Agents`. The agent is the reusable object that holds a model, a system prompt and tools. Each numbered version of it is fixed. When an update changes the agent, the platform creates a new version and leaves the existing one as it was. The rule applies to updates that change something, such as replacing the system prompt.